**Which tool names can a Claude Agent SDK agent use?**

I'm filling in the `allowedTools` array for my TypeScript agent and don't want to guess at spellings. Can it only read and write files, or is there more?

**Answer:** There is more than file access. The Claude Agent SDK's Hello World example lists these tools, among those available, in five groups:

- **File operations:** `Read`, `Write`, `Edit`, `MultiEdit`, `NotebookEdit`
- **Search:** `Glob`, `Grep`, `WebSearch`
- **Execution:** `Bash`, `Task`
- **Utilities:** `TodoWrite`, `WebFetch`, `BashOutput`, `KillBash`
- **Planning:** `ExitPlanMode`

Note the grouping: `WebSearch` sits under search, while `WebFetch` counts as a utility. Put the names you want into `allowedTools`, the `query()` option that holds the array of tools the agent can use.